**Which hostname is missing from `AllowedHosts`?**

C# project, Claude Managed Agents (beta), `limited` cloud sandbox. The key is valid, yet the Claude API answers 403 with `Requests sent from a sandbox with restricted network access are not allowed to use this endpoint.` What should I add?

**Answer:** No hostname will help. That message is one of the sandbox-restriction errors, and the Claude API itself returns those 400 and 403 responses. Extending the allowed hosts leaves them unchanged, whichever spelling your SDK uses: `AllowedHosts` in C# and Go, `allowedHosts` in Java and PHP, `allowed_hosts` elsewhere. The fix is to move the call out of the sandbox. Avoid switching to `unrestricted` networking as a workaround too, because it lets anything in the sandbox leave it.